**Reviewer can read cases but can't upload a response**

*I granted `s3:PutObject` on `review-responses/*`, and our reviewer still can't write the response file. What's missing?*

Check the key permission. Writing Safety Case responses to an Amazon S3 Case bucket for Enterprise Frontier Safeguards (beta on Claude Platform) takes two things: `s3:PutObject` on `review-responses/*`, which you have, and `kms:GenerateDataKey` on the bucket's key.

Both come on top of the read permissions a reviewer needs: `s3:GetObject` on the prefixes they read, `s3:ListBucket` on the bucket limited with an `s3:prefix` condition, and `kms:Decrypt` on the key. If you copied the read role and added only the S3 write action, `kms:GenerateDataKey` is the piece to add.